**Q: I assumed `/analyze` in Anthropic's Data Analyst plugin was just for pulling one number quickly. Is that all it's for?**

No, a single-number lookup is only one of four uses. The description of the `/analyze` skill in the Data Analyst plugin says to use it when you are looking up a single metric, investigating what's driving a trend or drop, comparing segments over time, or preparing a formal data report for stakeholders. A question about why conversion fell therefore fits the skill as well as a count of last week's signups does. One of its examples asks for both a cause and a breakdown:

```
/analyze What's causing the increase in support ticket volume over the past 3 months? Break down by category and priority.
```